**The GitHub and Google Sheets prompting tutorials**

The GitHub prompting tutorial and the Google Sheets prompting tutorial were the two recommended ways to learn prompt engineering with Claude, according to an evaluation answer in the Claude Cookbook guide "Retrieval augmented generation" (July 2, 2024). The GitHub tutorial was described as "example-filled", and the Google Sheets one as a "lighter weight version". The generated answer and the reference answer named the same pair.